**Q: I figured Windsor.ai for Social Media only shows review data for a Google Business Profile. Is there more to it than that?**

There is more; reviews are one of several reports. For Google Business Profile, the Windsor.ai for Social Media connector in the Claude marketplace can report views from Search and from Maps, as well as search keywords. It also reports three kinds of action: calls, website clicks and direction requests. Reviews complete the list. A café owner, for example, could ask Claude for the profile's Maps views, direction requests and calls together with its reviews, all through the same connector.